According to the analytics page of an esports scouting tool, every single session used a team of agents. The product manager knows that most scouts run just one. The developer's rule marks a session as "team" the moment any thread reports that it has started.

That rule misreads `session.thread_status_running` in Claude Managed Agents (beta). The event says that a session thread began executing, and every session emits it for its primary thread. A single-agent session sends it too, so its arrival proves nothing about team use.

In multiagent sessions there is more on the stream: transitions of child threads are also cross-posted to the primary stream, next to the primary thread's own. For the analytics flag, `session.thread_created` is a closer match, since it reports that a multiagent thread was created.